**"No response from API" after a single re-send**

A Claude Code turn going through a Claude apps gateway can stop with "No response from API" after just one re-sent request goes unanswered. This risk applies when developers use the first-byte deadline, `CLAUDE_STREAM_FIRST_BYTE_TIMEOUT_MS` (Claude Code v2.1.307 or later on their machines), which makes an unanswered streaming request retry sooner. The safeguard is a wide margin between the body idle timeout and the request timeout, so check that `API_TIMEOUT_MS` sits well above the body idle timeout.